An engineer who runs a scheduled agent job on the Claude API, and who wants a smaller bill with no loss of quality, has two large savings to take in order. The biggest comes from prompt caching. The runner-up halves the price of every token in exchange for asynchronous results, and its name is batch processing. Before counting on that second saving, the engineer should confirm how the agent is hosted, because a job running as a Managed Agents session cannot be batched.